A reply from the Anthropic API is built one word at a time. For each position, an output layer takes the contextualized embeddings (numerical representations of meaning, adjusted for context) and assigns a probability to every possible next word, for example 30% for "Quantum" and 23% for "Great". The model in use, such as "claude-haiku-4-5", picks a word, appends it to the sequence, and runs the whole process again. This loop is Claude's generation stage.